**Two subagent patterns: research before implementing and parallel modifications**

"Research before implementing" and "parallel modifications" are two patterns in Anthropic's guide to Claude Code subagents, which are isolated Claude instances with their own context windows. In the first, a subagent researches unfamiliar code before a feature is added and returns a synthesized summary instead of twenty files of raw context. In the second, subagents update the same pattern across multiple files at once. The guide says three working in parallel complete in roughly the time one would take.